**User profile IDs and the payer in Linked billing (Claude API beta, Python SDK)**

The user profile ID on a Claude API request names the profile that the request is for. In the Linked billing beta, a product that keeps per-person profiles plus one linked profile for the customer's organization picks the ID according to the payer. Customer-paid requests carry the customer's profile ID. Requests that you fund yourself can go on carrying the person's own ID, and because this Python call omits `billing_policy`, the beta header is optional:

```python
client = anthropic.Anthropic()

message = client.messages.create(
    model="claude-opus-5-6",
    max_tokens=1024,
    messages=[{"role": "user", "content": "Hello, Claude"}],
    user_profile_id="uprof_01HV9Z",  # you pay: the person's own profile
)
```